A graduate student is merging runs from two instruments whose exports record the measurement time in different styles. He needs to know which single style the standardized output expects.

His target format is the Allotrope Simple Model (ASM), a JSON-based standard for representing laboratory instrument data, and ASM uses ISO 8601 for dates and times. The ASM schema overview in the instrument-data-to-allotrope skill of Anthropic's bio-research plugin lists date formats among the common issues in this kind of conversion and gives this example:

```
2024-01-15T10:30:00Z
```

The value puts the year, month and day first, then a `T`, then hours, minutes and seconds, and it ends in `Z`. Whichever way each instrument wrote its timestamps, the student's ASM output should write them in this ISO 8601 form.